"Update" and the visibility dropdown, both in a chat's "Share" menu, manage a chat you've already shared from a classic Claude project on a Team or Enterprise plan. A shared chat is a snapshot of the messages sent before sharing. Clicking "Update" next to "New messages since last shared" adds the newer messages to that snapshot. Changing the visibility dropdown from "Shared" to "Private" unshares the chat and disables the direct link.